A computer science student hears that companies now hand whole codebases to software agents to rewrite in another language. He wonders what the engineers still do if nobody translates the files.

Anthropic's guide "How Anthropic runs large-scale code migrations with Claude Code" calls this an AI code migration: using AI agents to port a production codebase to a new language or framework. The engineers' job shifts. Instead of translating files by hand, they write migration rules and verification loops. The agents then translate, compile, and test, continuing until the new code's behavior matches the original. Matching behavior is the stopping point. Anthropic says this division of labor compresses projects that once took years into weeks.